**Q: My manager asked me to explain in one slide what the Claude API's limits are for. Is "stopping abuse" the whole story?**

It's half of it. The Claude API enforces its limits for two reasons: to prevent misuse and to manage capacity. Your slide should list both.

The limits that serve those purposes come in two forms. Rate limits cap requests per minute (RPM) and tokens per minute (TPM), and spend limits cap the monthly cost of API usage. Both are organized into usage tiers, and every tier has them, so having limits is the normal state for an organization using the API. An organization is placed on a tier automatically, can move to a higher one over time, and can request higher limits.